`get` and `set` are the two methods of `uiState` on `ListenerContext`, as defined in the UI State and Components Specification of the email-agent demo in anthropics/claude-agent-sdk-demos. `ListenerContext` is the object that event-handling scripts (listeners) receive. `get` takes a state ID string and resolves to data of the generic type `T`, or to `null`. `set` takes a state ID plus a value of type `T` and resolves to nothing. Both are asynchronous TypeScript methods.

```typescript
uiState: {
  get<T>(stateId: string): Promise<T | null>;
  set<T>(stateId: string, data: T): Promise<void>;
};
```